Moving a workload from one Bedrock offering to the other can change whether a paused Claude turn is resumable. A job on Claude Mythos 5 has that support on Amazon Bedrock but not on Amazon Bedrock (bedrock-runtime). A job on Claude Mythos 5.2 or Claude Fable 5.2 has it only on bedrock-runtime, through InvokeModel and not Converse. For Claude Sonnet 5.6 and Claude Opus 5.6, switching doesn't help, because neither offering lists them. The feature in question is the Resumable Messages beta of the Messages API, which both offerings leave out of AWS GovCloud.